A runner that repeatedly exits just after starting should be restarted with a wait that grows. When runners for a Claude Code self-hosted environment (public beta, Team and Enterprise plans) run in a Kubernetes Deployment, the kubelet provides this by default, lengthening the delay with each restart until it reaches a ceiling. Frequent draining, a normal kind of exit, can also put a pod in a back-off state, so check the runner's output to see whether a failed start is really behind `CrashLoopBackOff`.